**Briefing: uses of the Claude Financial Data Analyst beyond finance**

Anthropic's Claude Financial Data Analyst quickstart is a chat application in which Claude analyzes uploaded data and produces charts. Its README describes it as primarily designed for financial analysis and says that the assistant can be adapted to five other fields.

- **Environmental data analysis** covers climate change trends, pollution levels over time and renewable energy adoption across regions.
- **Sports performance tracking** starts from athlete performance data and extends to trends and patterns in team statistics.
- **Social media analytics** includes engagement data from various platforms, follower growth, interaction rates and sentiment trends in user comments.
- **Educational progress tracking** uses student performance data to show learning progress over time and to compare teaching methods or curriculums.
- **Health and fitness monitoring** processes personal health data from wearables and charts metrics like steps, heart rate and sleep patterns.

The application offers six chart types, which Claude can generate according to the context and the data. Line charts serve time series and trends, and area charts serve volume or quantity over time. Bar charts compare a single metric, while multi-bar charts compare several. Stacked area charts give component breakdowns, and pie charts give distribution analysis. By those pairings, a follower-growth trend suits a line chart, and one metric compared across regions suits a bar chart.

The README adds a use that combines charts with images: a pie chart can show what is most common inside a picture.